**Q: What does Claude do first under datapack-builder, before any spreadsheet gets built?**

It works through Phase 1, named Document Processing and Data Extraction. The datapack-builder skill in Anthropic's Investment Banking plugin, which turns material such as CIMs (Confidential Information Memorandums) and SEC filings into Excel data packs, divides this phase into five steps:

1. Step 1.1: Analyze source data
2. Step 1.2: Extract financial statements
3. Step 1.3: Extract operating metrics
4. Step 1.4: Extract market and industry data
5. Step 1.5: Note key context

Data normalization and standardization follow in Phase 2, and the Excel workbook is built in Phase 3.